**Checking for admin-published plugins in Claude Cowork**

Someone about to build their own Claude Cowork plugin should first find out what the organization already offers, since an admin may have published plugins for it. Doing this check before building anything shows whether a suitable package of skills exists. The place to look is Customize → Plugins, known as the Directory.